**Creating, changing, and listing caps on a Claude apps gateway**

One call both adds a new spend cap and changes an existing one, because the gateway's admin API keys each cap by its scope and period. This example sets a $500 monthly default for every developer, in USD cents:

```bash
curl -sS https://claude-gateway.internal.example.com/v1/organizations/spend_limits \
  -H "x-api-key: $GATEWAY_ADMIN_WRITE_KEY" \
  -H "Content-Type: application/json" \
  -d '{"scope": {"type": "organization"}, "amount": "50000", "period": "monthly"}'
```

To review what is configured, optionally narrowed by `scope_type` (`user`, `rbac_group`, or `organization`) and paged with `limit`, `after_id`, or `before_id`, send `GET /v1/organizations/spend_limits`.